What happens to a ticket after Claude, or another routing method, first assigns it says something about that first decision. If under 10 percent of tickets need reassignment, the system is on target, and the strongest performers keep this share at 5 percent or lower. Tickets passed up to higher support tiers should stay under 20 percent, with 10 percent or lower in best-in-class systems. The first share is called the rerouting rate, and a small value suggests accurate initial routing. The second is the escalation rate, where a small value often points to the same accuracy.